Field monitor, the Claude Managed Agents quickstart for weekly what-changed briefs, runs on `claude-opus-5-6` at low effort. Both choices are made in the YAML frontmatter of the agent definition, `agent.md`, where the model identifier and the effort level sit side by side as `id` and `effort`, indented under the `model:` key.

```yaml
name: Field monitor
model:
  id: claude-opus-5-6
  effort: low
```